**"plugin eval is currently in early access" in Claude Code**

The message "plugin eval is currently in early access" comes from `claude plugin eval`, the Claude Code shell command that runs a plugin against test cases and scores the results. It indicates that the installed build is older than the command's general availability. Upgrading resolves it: run `claude update`, start a fresh session, and run the eval command again.

```bash
claude update
```